Dictation is a speech input feature of Claude for iOS and Claude for Android. It lets a person say a prompt out loud instead of typing it on the phone keyboard. The app converts the spoken words into text, so the message reaches Claude as a written prompt and Claude answers in text. Dictation is started from the microphone icon on the right side of the chat input field.